Before her company adds a new sales data vendor, Hannah in procurement asks a simple question: what outside information does this vendor bring that her company does not already hold? The vendor is Onfire, an AI revenue-intelligence platform for selling to technical buyers, offered as a connector on the Claude marketplace. Onfire's own listing names four kinds of proprietary external data. It covers the public footprint of 50M+ engineers, community and event activity, granular technographics (data on the technologies that companies use), and real-time buying signals. Onfire adds that those signals include users posting anonymously. Hannah records each item as Onfire's claim, noting that this external data is what Onfire blends with a customer's own CRM and trial-signup records.